**Writing the messages that people see when signing in with Claude fails**

Interface text for login failures should match what each error actually establishes. Signing in with Claude (a Beta Service) uses the same OAuth protocol errors as Linked billing, minus the billing ones, and has sign-in-specific cases for five codes: `access_denied`, `invalid_grant`, `unauthorized_client`, `invalid_client` and `invalid_scope`. The first three are worked through here.

**`access_denied` on the redirect**

Avoid: "You declined the request."
Prefer: "Sign-in with Claude didn't complete. Choose another way to log in."

The code covers people who declined and people who can't approve. Someone who belongs only to Claude Enterprise organizations can't approve any sign-in request if one of those organizations has verified their email domain. Such a person needs a different login method, not a retry button alone.

**`invalid_grant` on a refresh**

Avoid: "Temporary problem. Retrying."
Prefer: "Sign in with Claude again to continue."

Here the refresh token has expired or stopped being valid. The app must send the person through a new sign-in.

**`unauthorized_client` on a code exchange**

Avoid: "Check your Claude account."
Prefer: "We couldn't finish signing you in. Our team has been alerted."

The remedy lies with the app's team, so pair this message with a real alert. One cause is that **Offline access** was switched off on the app's **Permissions** tab after the person approved a request with `offline_access`. That refusal leaves the authorization code unused, so the team can switch the setting on and the app can resend the code before it expires. Any other cause is a matter for your Anthropic account team.